`storage_not_approved` and the other Enterprise Frontier Safeguards (EFS) approval errors aren't a way to find unapproved user profiles. Anthropic can return these 400 errors in a workspace with EFS on, but some requests from unapproved profiles might not be refused. EFS still applies to the requests that get through, and their safety data is held in the workspace's bucket.